# What a `claude plugin eval` run leaves behind

`claude plugin eval`, available in Claude Code v2.1.269 or later, runs a plugin against a suite of test cases and scores the results. Whenever a run includes at least one case, it creates a `results/<timestamp>/` directory inside the eval directory and puts two files there: `aggregate-result.json` and `report.html`.

Where that directory sits depends on how you identified the plugin. If you gave a path, as in `claude plugin eval .`, the results land under the plugin. If you gave the plugin's name, they land under the directory you ran the command from.

The summary table, the JSON file and the HTML report are three renderings of one set of result data, so you can choose among them by audience.

The HTML report suits human readers. It is one self-contained file and makes no external requests, which means it opens from disk and can be attached to a CI job as it is.

The JSON suits scripts. A CI script can parse `aggregate-result.json` or capture the `--json` output; the two are the same document, marked `schemaVersion: 1`. Because later Claude Code versions can add fields, a script should skip any field it doesn't recognize.

A gating script usually reads only a handful of fields, but the document holds more. It includes the suite configuration, the definition of every grader (a grader is a pass/fail check on what Claude produced), and the grader results for each run, together with their explanations and evidence.